A developer at a podcast-transcription startup wants customers to approve a link to their own Claude accounts through a browser, and she is about to write a custom handshake and her own error parser. She first needs to know whether the flow follows a published specification she can code against.

It does. Claude Platform OAuth, a Beta Service whose endpoints and behavior can change, applies OAuth 2.0 (RFC 6749) in three places: the authorization code flow, the token endpoint, and error responses. The approval page is `https://auth.claude.com/oauth/authorize`, and the token endpoint is `https://auth.claude.com/v1/oauth/token`.

Her error handling can therefore start from RFC 6749. Errors on the redirect arrive as `error`, `error_description`, `state`, and `iss` query parameters. They are standard OAuth 2.0 errors, apart from `user_profile_already_linked`. Some endpoint responses, such as rate limits or outages, might not be JSON, and she handles those by HTTP status.